**Q: If I switch off deleting for Claude for Outlook, will my users lose inbox cleanup altogether? And how do I know the change has actually landed?**

Most cleanup keeps working. With deletion turned off by an administrator, Claude in the Outlook add-in can still archive, file, flag, and draft mail. Your users also remain free to delete messages themselves in Outlook, since the restriction applies to what Claude does.

To verify it, wait until the updated manifest has reached Outlook, then ask Claude to delete a test email. Claude should answer that an administrator has turned off deleting, which is the same explanation users get when they make such a request.